Chats and comments are left behind whichever method an owner uses to save a project from claude.ai/design, the standalone Claude Design site. Anthropic described two methods in its changelog on December 1, 2026. One produces a ZIP download with the project's files. The second is an option chosen within the project itself, named Move to Claude. In both cases the project's owner is the person who takes the action.